An HR platform automates employee onboarding as a multistep run. One step is waiting for a manager to approve an account creation when the step's work is stopped for a reason unrelated to spending. The approval request is closed, and the step shows as failed.

The step ran on a workflow run's thread in Claude Managed Agents (beta, header `managed-agents-2026-04-01`). With async tools, a run's thread follows the rules for a subagent's thread, so for example a call that waits on you reaches the primary thread's stream immediately. It also has rules of its own.

One of them explains this case. A stop other than the budget fails the thread, ends its scripts and closes its open calls, even calls that wait on you. The platform's approval screen should withdraw the manager's pending request, since that call is no longer open.